**Q: Does Claude Sonnet 5.6 still let me cap reasoning with a fixed number of thinking tokens, the way Claude Sonnet 4.5 did?**

No. Claude Sonnet 5.6 has no thinking budgets. A Messages API request that contains `thinking: {"type": "enabled", "budget_tokens": N}` is rejected with a 400 error, whatever value N has:

```text
"thinking.type.enabled" is not supported for this model. Use "thinking.type.adaptive" and "output_config.effort" to control thinking behavior.
```

This is a breaking change for code coming from Claude Sonnet 4.6, Claude Sonnet 4.5, Claude Sonnet 4 or Claude Haiku 4.5. The replacement is what the message names: adaptive thinking, in which the model determines when and how much to think, plus an effort level in `output_config.effort`. Effort is the only request parameter that controls how much Claude Sonnet 5.6 thinks.